**The plugin cost that every user pays**

Component names, `description` frontmatter and `when_to_use` frontmatter from a Claude Code plugin's skills, agents and commands add tokens to each session that has the plugin enabled. Nothing has to be invoked for this to happen, so all users bear the cost. The shell command `claude plugin details` totals these tokens as an estimate and labels the result Always-on. An author trimming a plugin should aim at that figure.